While tidying device configuration at a publishing house, Tobias finds a setting that pins the model reviewing Claude's actions. He wonders whether keeping it preserves that local review indefinitely.

It doesn't. In Claude Desktop on 3P, the built-in safety check for Auto mode, where a classifier reviews Claude's actions, ends for all organizations. Choosing a model with `autoModeClassifierModel` can't bring the check back once it has ended. From that point the key has no effect in Claude Desktop 19.9903.1 or later, and Claude Desktop asks the model provider for the review even on a gateway where server-side Auto mode checks are off. Tobias should remove `autoModeClassifierModel` when two conditions are met: the built-in safety check has ended, and he has updated every device.